When an agent and a customer need to share a guided Unity environment, the Zoom Video SDK scenario that fits ties scene state to session participant roles. The partner-built Zoom plugin for Claude describes this as "Agent + customer co-presence in guided Unity environments." Its video-sdk skill, in the anthropics/knowledge-work-plugins repository on GitHub, names the scenario support walkthrough spaces.